**Holding only an `org_` identifier**

An integration that stored an `org_`-prefixed organization identifier does not have to convert it before narrowing a Claude Compliance API query, and one that stored the bare `uuid` from List organizations is equally ready. The Activity Feed, chats and messages retrieval, and the remote session list take both forms through their `organization_ids[]` filter. Local sessions cannot be narrowed this way, because their list offers no filter by organization.